An electric utility runs its outage-reporting assistant on Claude through Amazon Bedrock. An engineer is writing an alert that fires when the long instruction block stops being reused, and needs to know which response fields to read and what happens to prompts that are too short.

The feature is prompt caching, which stores a prompt prefix once it reaches a model-dependent minimum length. Those minimums, such as 512 tokens for Claude Opus 5 or 4096 for Haiku 4.5, apply on every platform where the model is available.

For Bedrock there is an extra step. Anthropic's docs send Amazon Bedrock users to AWS's prompt caching documentation for three things: per-model minimums, failure behavior and usage-field names. On the Claude API, a too-short prefix gives no error and reports `cache_creation_input_tokens: 0`. The engineer should confirm the Bedrock field names and failure behavior with AWS's documentation before building the alert on them.